**Q: I'm looking for the Chat and Cowork toggles in Claude Desktop's Setup window and can't find them. There was one for Advanced file analysis too. Where did they go? Third-party (3P) deployment.**

They were removed. For third-party deployments, Claude Desktop v5.1231.0 (2026-11-10) took the Chat, Cowork and Advanced file analysis switches out of the Setup window, starting 12:00 PM PT on November 10, 2026. A single control took their place: the Unified Claude switch, which sets `desktopHome`. If you're following older setup notes that mention those three switches, look for the Unified Claude switch in the Setup window instead.